Lena's branch reworks the login flow of a booking site and also touches a few unrelated files. She wants a deep bug hunt before merging, and she wants the results explained in terms of the login work she cares about most.

Ultrareview, Claude Code's research preview multi-agent review in the cloud, accepts a description in plain words after the command:

```text
/code-review ultra check my auth changes
```

Claude keeps the text as a note, shows it in the launch dialog where Lena confirms the run, and relates the findings to it when they arrive. The note doesn't narrow the review to the authentication files. The scope is still her current branch, the same as running `/code-review ultra` with no argument. The text counts as a note only when it has more than one word and isn't a branch name or PR reference.